**Is it true that claude.com has some kind of chat for buying, so I don't have to wait for sales to get back to me?**

Yes. The Contact sales page on claude.com offers a chat with a buying agent under the heading "Skip the wait." The page describes it this way: "Chat with our buying agent and get started in minutes." A "Chat now" option accompanies that text.

The timing of a few minutes is Anthropic's own claim on that page. The chat sits alongside the other routes listed there, which are contacting the sales team for custom support with the Claude API or with large, complex deployments, exploring the self-serve plans, and visiting the support center for technical questions.